**`-f values.yaml` versus `--reuse-values` for an MCP tunnel**

`-f values.yaml` hands Helm the complete values file when you upgrade a Claude Enterprise MCP tunnel, and it is the option to use. Its alternative, `--reuse-values`, carries a specific risk: Helm can hold on to a route that you already deleted. Make your edits in `values.yaml`, leave `--reuse-values` off, and supply the full file together with the chart version and digest that you recorded:

```bash
helm upgrade mcp-tunnel \
  oci://us-docker.pkg.dev/anthropic-public-registry/charts/tunnel:<chart-version>@<chart-digest> \
  -n mcp-tunnel \
  -f values.yaml
```